**Dialogue in one place, execution state in another**

Two things move forward when a conversation with Agent Skills continues in the Claude Messages API. The dialogue consists of the first user prompt, Claude's earlier text blocks merged with newline characters, and the fresh question. The execution state comes from the reused `container.id`, which accompanies the `skills` list and the code execution tool. In Python, with `response1` as the first reply and `messages` already holding the first prompt:

```python
earlier_text = "\n".join(block.text for block in response1.content if block.type == "text")
messages += [
    {"role": "assistant", "content": earlier_text},
    {"role": "user", "content": "What was the total revenue?"},
]
container = {
    "id": response1.container.id,
    "skills": [{"type": "anthropic", "skill_id": "xlsx", "version": "latest"}],
}
tools = [{"type": "code_execution_20250825", "name": "code_execution"}]
```